To hear founders of two Claude customers speak alongside someone from Anthropic's Applied AI team, viewers can watch a webinar that Anthropic offers on demand. Solve Intelligence is represented by co-founder and Chief Research Officer Sanj Ahilan, and Blitzy by co-founder and CTO Sid Pardeshi, while Marius Buleandra appears for Anthropic. The session's full title is "Building Products on Claude Opus 4.7 — A Customer Success Story with Solve Intelligence and Blitzy."